Amara, an on-call site reliability engineer, learns that someone revoked her fixer's access to the error tracker. She has to sign in again and would like to know what the sign-in code does and whether it confirms that the new access works.

Her fixer is the Sentry autofix quickstart for Claude Managed Agents, and the login helper is `src/sentry-login.ts`. She runs it with:

```bash
npm run sentry-login
```

The helper carries out MCP OAuth in three parts: discovery, dynamic registration and PKCE. It stores the result in an `mcp_oauth` vault credential, an entry in an Anthropic vault that holds the access and refresh tokens for Sentry's MCP server. After storing the credential it runs a validation probe and prints `credential: validation status <status>`, where the status is `valid`, `invalid` or `unknown`. That line tells Amara whether the new credential passed.